Identifying one membership record in the Claude API takes two pieces of information: which Workspace, and which User. The ID of the Workspace is passed as the string `workspace_id`, and the ID of the User is passed as the string `user_id`. They are placed in the URL path as `/v1/organizations/workspaces/{workspace_id}/members/{user_id}`, and they are the two path parameters of the Get Workspace Member endpoint.